**Q: When building Agent Skills support into an agent, should I write a detailed usage guide in the prompt explaining each skill's workflow?**

Keep it short instead. Beside the skill catalog (the list of skill names and descriptions that the model sees), include a concise instruction block. Its purpose is to tell the model that skills exist, when to use them and how to load them.

Word the block for the activation mechanism your agent supports. With file-read activation, it points the model to the `SKILL.md` path, and with a dedicated tool such as `activate_skill`, it tells the model to call that tool. Per-skill workflows don't belong there, because the detailed instructions come from the skill content itself once the skill is loaded.